Forty percent is the saving on typical workloads for upgrading from Claude Opus 5 to Claude Opus 5.5, yet Anthropic measured 78% per solved task for the same upgrade on a coding benchmark. The size of the saving depends on the work. The higher figure comes from a setup where one agent handles one written task by itself and tests judge the outcome. That setup describes the SWE-bench Pro subset, where the 78% was measured, and also Terminal-Bench 3.